# Decision guide: `forceRemoteSettingsRefresh` on Claude Code self-hosted runners

Claude Code sessions in a self-hosted environment (public beta on Team and Enterprise plans) may fetch server-managed settings from Anthropic's API. The `forceRemoteSettingsRefresh` key stops such a session from starting when the fetch fails. It goes in the `managed-settings.json` inside the runner image:

```json
{
  "forceRemoteSettingsRefresh": true
}
```

Whether to add it depends on what the environment runs.

| The environment's sessions | Set the key? | Reason |
| :- | :- | :- |
| Fetch server-managed settings, and no Claude Tag channels are routed there | Yes, if a failed fetch should block startup | The session doesn't start when the fetch fails |
| Include Claude Tag channel sessions that an Owner routed there | No | Anthropic's API refuses their settings request, so they would fail to start |
| Send model requests to Bedrock or Agent Platform | It makes no difference | They never fetch server-managed settings and start either way |

**Claude Tag channels.** These sessions still read the image's `managed-settings.json`, so their rules belong there. If other sessions need the key, run those in a separate environment.

**Bedrock or Agent Platform.** Enforce rules for these sessions from the same `managed-settings.json`.

**Organizations with no server-managed settings.** When the API replies that none exist, the fetch counts as successful, so the key doesn't block those sessions.

**Key already set in the claude.ai admin console.** Add it to the image anyway. A new session holds no cached copy of server-managed settings, so a console-only key hasn't reached it yet. If its fetch fails, the session runs without those settings until a later fetch succeeds.